Mara works in regulatory affairs at a small company whose moderate-risk device resembles several products already on the market. Before drafting a study, she wants to see which comparable devices the FDA has cleared lately.

The clinical-trial-protocol skill in Anthropic's anthropics/healthcare GitHub repository handles this in Step 2A.3b of its research-protocols reference, the 510(k) Research Track. The track applies to Class I or Class II devices that have predicates, the already-cleared devices used for comparison. It tells Claude to query the FDA 510(k) Database for the device type and extract data from 3-5 recent predicates. Priority goes to clearances from the last 5-10 years and to devices with a similar indication.

The research informs protocol development. The skill produces preliminary protocols only, which do not constitute official FDA or IRB determination or approval.